A Kubernetes deployment of self-hosted Claude Managed Agents with three environments needs three separate sandbox deployments when its database is restored from a backup. Each environment has its own Helm release name, namespace and sandbox values file, and those replace `cma`, `cma` and `cma-values.yaml` in the command below. Restart stopped workers and copy out `/workspace` files from sessions newer than the backup beforehand, because those files are deleted permanently. From the old archive's top directory, the sandbox chart is deployed, restarting the dispatcher, with:

```bash
helm upgrade cma kubernetes/chart --namespace cma -f cma-values.yaml --wait
```